The tests finish just as Claude calls a quick tool to do something else. What goes out next? In Anthropic's example Python loop for async tools on the Claude Messages API, a single message holds both the quick tool's answer and the outcome of `run_tests`, which had earlier been answered as `running`. The same rule covers any message in which the loop answers calls: finished work isn't kept back for later. A delayed outcome of this kind is called a late result.